**Q: If I build my Zoom bot on the Meeting SDK for Linux, it stays hidden from the other attendees, right?**

No. According to the meeting-bots guide in the partner-built Zoom plugin for Claude, a bot built with the meeting-sdk/linux skill joins the meeting as a visible participant. The guide's join example even gives it a display name, "My Transcription Bot". When you need access to meeting media without a visible participant, the guide points to a different skill, zoom-rtms, which it describes as the alternative for invisible media access.